**If I make my report-builder tool async on the Claude API, is every call to it async from then on?**

No. A tool's definition contains nothing that marks it as async, so your application decides call by call. A call becomes async when you answer it first with a running result, a `tool_result` with `"status": "running"`. Only calls to custom tools can be handled this way, and the model must support async tools.

Several policies work. You can send a running result for every call of the report builder. You can give it a few seconds and send one only if it hasn't finished. Or you can add an input of your own to the tool, such as `run_in_background`, and let Claude choose.